Three people at an online shop share responsibility for its background processes. The owner works in Claude Chat, the operations lead uses Cowork, and the developer spends the day in Claude Code. They want to know whether only one of them will be able to handle the shop's automated work, or whether each can do it from the place they already use.

The Claude marketplace listing for the Make plugin names all three places. According to it, users can build, run, and manage Make automations and AI Agents from Claude Chat, Cowork, or Claude Code. The developer could build an automation in Claude Code, and the same three actions are offered in the other two.

The listing also says these automations and AI Agents are connected to the apps and data they need.